Getting Claude to act inside Microsoft 365, and not merely retrieve information from it, depends on turning on write tools. A member of a Team or Enterprise account whose organization has enabled them can ask Claude to manage a calendar event or send a message instead of just finding one. These write tools belong to the Microsoft 365 connector for Claude, which added writing to its earlier ability to read and search.